Claude Fable 5 was the first model Base44's team tested that could reason as if it understood how software is built, according to Yoav Orlev, Base44's Head of Product, in Anthropic's July 2026 customer story. Orlev compared working with it to working with a senior engineer: such an engineer needs only a briefing on the goal and the why, while a junior engineer needs every step specified and constant checking.